**Writing unit tests for the sample `is_allowed` helper. What should pass and fail?**

The sample URL policy for the SDK browser toolset (beta) delegates its rules to a boolean function, `is_allowed(url)` in Python and `isAllowed(url)` in TypeScript. It approves `about:blank` outright. Anything else needs an `http` or `https` scheme plus a listed host:

```python
ALLOWED_HOSTS = ("example.com", "iana.org")
listed = any(host == name or host.endswith(f".{name}") for name in ALLOWED_HOSTS)
return parts.scheme in ("http", "https") and listed
```

`parts` is the parsed URL and `host` its hostname. Expect `True` for `about:blank`, `http://example.com` and `https://docs.example.com`. Expect `False` for `https://badexample.com`, which lacks the dot before the listed name, and for `ftp://iana.org`, which has the wrong scheme. Passing tests won't make the sample production grade.